`/plugin`, run with no plugin name in a Claude Code terminal session, opens the plugin panel on its **Discover** tab. That tab lists the plugins available from the marketplaces you have. Start typing to search the list, and press **Enter** on a plugin to open its details.

```text
/plugin
```